**`external_storage` events as one signal among several**

`external_storage.failed` and `external_storage.recovered` are Claude API organization webhook events (beta) about customer-owned storage buckets, and either one can be missed. As a result, an endpoint might receive `external_storage.failed` twice in a row, or `external_storage.recovered` with no `external_storage.failed` before it. Don't make them your only signal. Also watch for objects arriving in the bucket while you send requests, and catch up on missed events at a regular interval.